To keep the page useful at the 6am meeting when nobody was available overnight, Claude for Manufacturing replaces a question with three disclosures. The result appears with a provisional label. Both sides appear word for word, spelled as each data source spelled them. Whatever the run relied on is listed as proposed and awaiting approval, and the person reading the page accepts or rejects it. The plugin's `approval-gates.md` file gives these steps to Chain 3, the unattended run, for any point where an attended run would have asked first.